**Capping the issuer list and showing archived issuers**

Every item is fetched when no limit is given, and a limit of 0 has the same effect. To cap how many federation issuers the Anthropic Terraform provider retrieves, set the optional Number argument `max_items`. Archived resources are left out by default, and bringing them in takes the optional Boolean `include_archived`, whose default is false. These are the two optional arguments of the `anthropic_federation_issuers` data source.

```hcl
data "anthropic_federation_issuers" "everything" {
  include_archived = true
  max_items        = 0
}
```